# Interview questions: reaching for more capability with Claude Sonnet 5.5

These questions test whether a candidate knows the options when a task seems to need deeper reasoning on the Claude API. Effort is the main control over how much the model thinks.

**A session runs at `low`, and one question is hard. What do you do?**
A strong answer places a per-message effort change to `high` before the user's hard question and a change back to `low` once Claude has replied, since each change persists until replaced. The candidate should add that the feature is in beta, keeps the prompt cache, and works only with adaptive thinking. With `between_tools`, the setting that removes up-front thinking, it returns a 400 error.

**Why not run everything at `max`?**
On Claude Sonnet 5.5, thinking and replies become much longer at `xhigh` and `max`, so those levels are for work with a measured quality gain. After completing a task there, the model can open its own review and verification rounds, use subagents for them when the harness supplies subagents, and make related fixes it spotted. The added time and tokens are why routine work goes at `high` or below, where this is rare.

**Can you keep `xhigh` and turn off up-front thinking?**
No. Neither `xhigh` nor `max` accepts `between_tools`; it is accepted at `high` or below.

**Results on a very hard, long-horizon project fall short. Is the old Claude Sonnet 5 prompt to blame?**
Probably not. Claude Sonnet 5 prompts should perform well on Claude Sonnet 5.5 unchanged, and that model's prompting patterns are still a reasonable starting point. For the hardest long-horizon work, the better move is an Opus model.